Marisol has built a new agent for the anthropics/agent-sdk-workshop repository, one that helps a restaurant manager decide what to reorder. Her notes on it are scattered across chat messages, and a colleague who wants to try it cannot tell what it is for.

The repository includes a README template for documenting a new workshop agent, at `extend/_template/README.md`. It opens with two things: the agent's name as the title, and a one-sentence description of what the agent does and who it's for. The placeholders look like this:

```markdown
# [Agent Name]

One-sentence description of what this agent does and who it's for.
```

Marisol replaces `[Agent Name]` with "Pantry Reorder Agent" and writes a single sentence beneath it: "Reviews stock levels and recommends supplier orders for restaurant managers." That sentence covers both the job and the audience, as the template asks.